**Programmatic tool calling and the size of the `tools` array**

Programmatic tool calling has a reported savings range tied to how many tools a request defines. Across production Claude API traffic, requests with between 10 and 49 tool definitions in the `tools` array see typical token savings of 20 to 40 percent when the feature is enabled. The feature means that Claude writes code to call those tools in a code execution container, which takes tool version `code_execution_20260120` or later. The range describes typical traffic only, and a given application's savings depend on its workload shape.